**Q: Card border in an MCP App, matching Claude's look. What CSS?**

Use Claude's host style variables for the width, color and corner radius:

```css
.card {
  border: var(--border-width-regular, 0.5px) solid var(--color-border-primary);
  border-radius: var(--border-radius-md, 8px);
}
```

Three variables are involved: `--border-width-regular` for thickness, `--color-border-primary` for the line color, and `--border-radius-md` for the rounding. They are CSS custom properties that Claude sends in `hostContext`, and they become usable after your app writes them onto `:root` with `applyHostStyleVariables` from `@modelcontextprotocol/ext-apps`.

The `0.5px` and `8px` values are fallbacks for rendering outside a host. The border color follows the user's light or dark mode inside Claude once `applyDocumentTheme` has set the root `color-scheme`, because Claude's token values use CSS `light-dark()`.